**Is `!Valid()` a safe test for "the API left this out"?**

*A reviewer flagged my use of `!res.JSON.Name.Valid()` as "property omitted" in code using the Anthropic Go SDK. Seems equivalent to me. Who's right?*

Your reviewer is. `.Valid()` on a response's `respjson.Field` metadata returns false in three situations: the property is absent, its value is `null`, or it failed to unmarshal. One boolean can't separate those. `.Raw()`, which returns the property's raw JSON, can separate null from missing through two constants. `respjson.Null` equals `"null"`, and `respjson.Omitted` equals `""`.

```go
switch res.JSON.Name.Raw() {
case respjson.Null:
	// the response contained "name": null
case respjson.Omitted:
	// the response had no "name" property
}
```

Keep `.Valid()` for the simpler question of whether the Go field holds a usable value.